An IDE extension in C# has already had Claude review one function. The programmer now asks about the calling code and ticks a box requesting type annotations. The extension's author had been gluing that preference onto the programmer's text, which mixed the app's instructions with the user's words.

With the Claude C# SDK, the preference can travel as a mid-conversation system message. The extension adds the user's turn, adds a `SystemMessageParam` directly after it, and sends the same `System` string as the earlier request.

```csharp
messages.Add(new UserMessageParam { Content = "Now review the calling code." });
messages.Add(new SystemMessageParam { Content = "From now on, include type annotations." });

var second = await client.Messages.Create(new MessageCreateParams
{
    Model = "claude-opus-5-6", MaxTokens = 1024, System = "You are a code reviewer.", Messages = messages,
});
```

The `messages` variable is the `List<MessageParam>` holding the conversation so far, and `client` is an `AnthropicClient`.